**`BetaWorkspaceRole`**

`BetaWorkspaceRole` is the type that enumerates Workspace roles in the Claude platform's beta Workspaces API. It has five string values, each starting with the prefix `workspace_`. They name the admin, billing, developer, restricted developer and user roles, and the exact spellings are as follows.

```
"workspace_admin"
"workspace_billing"
"workspace_developer"
"workspace_restricted_developer"
"workspace_user"
```